`thinking-binding-controls-2026-08-01` is the beta header value that a Claude API request needs in order to include `thinking.block_binding`. Without it, the response is a 400 reading `block_binding: Extra inputs are not permitted`.

```
anthropic-beta: thinking-binding-controls-2026-08-01
```

The header helps only where the controls beta is offered. Elsewhere, `block_binding` should be removed and strip-and-retry used, which means stripping thinking blocks from the history after an invalid-signature error and sending the request again.